**Which Compose service opens the outbound tunnel in MCP Tunnels?**

The outbound-only connection to Cloudflare's edge, which spares you from opening inbound firewall ports, comes from Cloudflare's tunnel agent. In the Docker Compose reference deployment of MCP Tunnels, which is in private beta, the agent's container executes `tunnel --no-autoupdate --config /etc/cloudflared/config.yaml run`. That config path is a read-only mount of the host file `./config/cloudflared-config.yaml`, and the container is given the `TUNNEL_TOKEN` environment variable. Its image is `cloudflare/cloudflared`, pinned by a digest you can check on Docker Hub, and the service is named `cloudflared`.